**We run webinars on Zoom and I'd love a ping whenever someone signs up. Is there a webhook event for that, and what else exists for webinars?**

The event you want is `webinar.registration_created`, which fires on a new registration. It is one of four webinar events listed in the webhooks reference of the partner-built Zoom plugin in Anthropic's knowledge-work-plugins repository. The other three follow the webinar itself: `webinar.created` fires when a webinar is scheduled, `webinar.started` when it begins and `webinar.ended` when it ends. An `events` array for a subscription to all four looks like this:

```json
{
  "events": [
    "webinar.created",
    "webinar.started",
    "webinar.ended",
    "webinar.registration_created"
  ]
}
```